**`503` on the Linked billing status check versus the unlink endpoint**

A `503` calls for different handling on the two Linked billing user profile calls in Claude Platform OAuth (beta). From the status check, `GET /v1/user_profiles/{id}`, it can simply be retried with backoff. From the unlink endpoint, `POST /v1/user_profiles/{id}/unlink`, it means that only some connections might have ended. A connection is the record tying a customer's Claude organization to a user profile. To finish the unlink, send a revocation request to `auth.claude.com` for each `connection_id` stored before the failed request.